An invalid refresh token, or an irrecoverable error from the OAuth server, leaves an `mcp_oauth` credential in a Claude Managed Agents vault unable to refresh, and the beta webhook for this is `vault_credential.refresh_failed`. Retiring the whole vault emits events per credential. Deleting a vault that holds two credentials produces `vault.deleted` and two `vault_credential.deleted` events, while archiving it produces `vault.archived` and two `vault_credential.archived` events.